**`ANTHROPIC_DEFAULT_*_MODEL` variables on Agent Platform**

The `ANTHROPIC_DEFAULT_*_MODEL` environment variables pin Claude Code's model aliases to specific versions on Google Cloud's Agent Platform, formerly Vertex AI. Each one takes an Agent Platform model ID. In Bash or Zsh, this sets the Opus, Sonnet and Haiku aliases:

```bash
export ANTHROPIC_DEFAULT_OPUS_MODEL='claude-opus-4-8'
export ANTHROPIC_DEFAULT_SONNET_MODEL='claude-sonnet-5'
export ANTHROPIC_DEFAULT_HAIKU_MODEL='claude-haiku-4-5@20251001'
```

Once the pins are in place, older versions can additionally be hidden from the `/model` picker.